A solutions architect adapting a carrier demo wants to know where the customer assistant and the staff assistant get their separate settings, especially those on plan disclosures and regulated fees. In the telecom example of Anthropic's anthropics/commerce-agents repository, one file holds both: `api/agent_config.py`.

The shopping config, used by the storefront agent, makes two choices. It turns on `enable_disclosures`, and it keeps the default `domain_rules` on account values. The merchant config, used by the portal agent, puts the regulated fee fields in `protected_fields`.

Since both agents run over the one ACME Mobile catalog, the architect can compare their settings in that single file. For disclosures and account-value rules he reads the shopping config, and for the treatment of regulated fee fields he reads `protected_fields` in the merchant config.